# Two sides of validation in Workload Identity Federation

Workload Identity Federation (WIF) lets a workload trade a JWT from its identity provider for a short-lived Anthropic access token. Anthropic checks two kinds of input: the configuration you write for issuers and rules, and the JWT that arrives at `POST /v1/oauth/token`. Knowing which side a constraint belongs to tells you whether to fix your settings or the token.

**The configuration side.** Names for issuers, rules and service accounts must match `^[a-z0-9-]+$` and run from 1 to 255 characters, so `batch-jobs` is valid and `Batch_Jobs` is not. `token_lifetime_seconds` takes an integer from `60` to `86400` and defaults to `3600`; a value outside that range is rejected at request time.

A rule's `match` block, which decides which JWTs the rule accepts, needs at least one of `subject_prefix`, `claims` or `condition`. Anthropic refuses an empty block, and a block holding only `audience`, to guard against rules that accept every token from an issuer.

When `issuer_url`, `jwks.discovery_base` or `jwks.url` fails URL validation, the response is `400 invalid_request_error`, and the message begins with the field at fault, as in `issuer_url: url must use https scheme`.

**The token side.** The JWT travels in the request's `assertion` field. It can be at most 16 KiB, and it must carry `sub`, `iat` and `exp`. Its header needs a `kid` that matches a key in the issuer's JSON Web Key Set (JWKS); a token without `kid` is rejected. The signature must come from an asymmetric RSA or ECDSA algorithm: ES256, ES384, ES512, RS256, RS384, RS512, PS256, PS384 or PS512. The HMAC algorithms `HS256`, `HS384` and `HS512` are rejected, and so is `none`.